**Q: Raw media formats in the Zoom Video SDK for Windows: what do audio and video arrive as, and which interfaces are involved?**

Audio is 16-bit PCM, handled by `AudioRawData`, and video is YUV in I420 format, handled by `YUVRawDataI420`. The partner-built Zoom plugin's Windows reference (anthropics/knowledge-work-plugins) lists these two among six raw data interfaces. `YUVProcessDataI420` holds YUV processing data. `IZoomVideoSDKRawDataPipe` is the raw data pipe for video and share, and `IZoomVideoSDKRawDataPipeDelegate` is the matching raw data sink, the interface you implement to receive frames. `IYUVRawDataI420Converter` is the I420 YUV converter. Both the pipe and its delegate serve share content as well as video.